**Rule R5: required pedagogical infrastructure**

Rule R5 in the social studies reference of Anthropic's `k12-lesson-differentiation` skill requires every differentiated lesson to include all four of these elements, each in a specified place:

| Element | Where it appears |
|---|---|
| Formative check | Teacher plan and per-level worksheet |
| Anchor activity (a task for early finishers) | Teacher plan and all three worksheets |
| Flexible-grouping language | Teacher plan |
| Per-level misconception notes | Teacher plan |